**Q: I'm new to all this. I saw the headline "Claude can now use tools," but what was connecting Claude to outside tools supposed to accomplish?**

That headline belongs to Anthropic's May 30, 2024 announcement of tool use, the feature that lets Claude interact with external tools and APIs. Anthropic named three things that the feature made possible for the Claude 3 models: performing tasks, manipulating data, and providing responses that are more dynamic and more accurate. A support chatbot is one example Anthropic gave. By searching a database or using a web API, Claude could give customers instant, accurate answers to their inquiries.